**Q: I take it /weekly-marketing-sales-summary in the Windsor.ai for CRM & Pipeline plugin compares this week with the same week last year?**

No, the comparison is with the period immediately before. The `/weekly-marketing-sales-summary` command sets the last 7 days against the 7 days before them. It compares five measures: ad spend, leads, new deals, won deals and won revenue. The command is part of Windsor.ai for CRM & Pipeline, the Claude marketplace plugin that connects a CRM, ad accounts and Google Analytics 4 to Claude through Windsor.ai.